**New to this. What do I have to do before the first run of the Eval-Driven Agent Development workshop, and why is there a Docker build?**

Setup for this Anthropic Code with Claude workshop has three stages: clone and install, authenticate, and build the render image.

```bash
git clone <REPO_URL>
cd eval-driven-agent-development
npm install

export ANTHROPIC_API_KEY=sk-ant-...

docker build -t cwc-pptx-render .
```

`<REPO_URL>` and `sk-ant-...` are placeholders for the repository address and your own Anthropic API key. The Docker build produces an image tagged `cwc-pptx-render`, which packages LibreOffice in a container. The grader, the part of the workshop that scores the agent's slide decks, uses that container.